A factory's quality inspection app summarizes defect reports with the Claude API, calling Anthropic directly. It works on a developer's laptop at home but can't connect from the plant network, which blocks outgoing traffic to any destination not on an approved list.

The plant needs to allow connections to Anthropic's inbound IP addresses, the ones your network connects to in order to reach the Claude API, Claude Console, and claude.ai (including Team and Enterprise plans). The IPv4 ranges are:

```text
160.79.104.0/23
153.61.224.0/22
```

The IPv6 range is:

```text
2607:6bc0::/48
```

"Inbound" is Anthropic's view, so these entries go in the plant's rules for outgoing traffic. They don't apply to API requests made through Claude Platform on AWS or Claude Models on Google Cloud (Anthropic managed), which go to the cloud provider's endpoint.